**Delivering a client secret without a helper script**

An administrator whose managed MCP server needs a client secret can skip installing a secret-printing helper script on every device, provided that Claude Desktop's configuration arrives by MDM or from a bootstrap server. Such a configuration may include the secret directly, whichever identity provider issued it. The authorization server must still be named whenever a secret is supplied. The key that carries the inline value is `oauth.clientSecret`, within the server's `managedMcpServers` entry.